Vaults are the credential store of Claude Managed Agents, a beta feature reached in Go through `client.Beta`. An MCP server's credentials are kept in a vault rather than in the agent definition. The Go SDK creates one with `client.Beta.Vaults.New` and adds credentials with `client.Beta.Vaults.Credentials.New`. The matching server entry on the agent, shown below with only a name and a URL, carries no auth.

```go
vault, err := client.Beta.Vaults.New(ctx, anthropic.BetaVaultNewParams{
    DisplayName: "Alice",
})

// On the agent: no auth
servers := []anthropic.BetaManagedAgentsURLMCPServerParams{{
    Name: "github",
    URL:  "https://api.githubcopilot.com/mcp/",
}}
```